**Cancel a Message Batch (Claude API)**

Cancel a Message Batch is the Claude API endpoint for canceling a Message Batch, which is a batch of Message creation requests. It is called with the `POST` method, and the batch to cancel is identified by the `message_batch_id` segment of the path, followed by `/cancel`:

```
POST /v1/messages/batches/{message_batch_id}/cancel
```

One timing condition applies: batches may be canceled any time before processing ends.